The report's full viewer and hillclimb's status table are the two places where side-channel metrics appear as columns in an eval built with `/claude-api build-eval` for a Claude app. Side-channel metrics are per-case measurements besides output quality, such as cost or latency. Both views draw their columns from `perf_fields` in `_state.json`, which holds the metrics that were picked. A metric that was not picked gets a column in neither one.